Putting SDK-rendered Zoom video into a Win32 window that the app owns starts with measuring the window's client area through `::GetClientRect(hMyWindow, &rc)`. That rectangle and the window handle go to the Custom UI manager of the Zoom Meeting SDK for Windows, which builds the container with `CreateVideoContainer`. The partner-built Zoom plugin's example (Anthropic's knowledge-work-plugins repository) follows up with `SetEvent`, `Show()` and `SetBkColor(RGB(30, 30, 30))` on the container, the last one for a dark background.

```cpp
::GetClientRect(hMyWindow, &rc);
err = pCustomUIMgr->CreateVideoContainer(&pVideoContainer, hMyWindow, rc);
```